For the third time this afternoon, the maintainer of an astronomy club's observation-log summarizer has killed a background batch, and a new one has appeared in the same session. Some finished summaries are worth keeping.

On self-hosted Claude Managed Agents, those batches are workflow runs from dynamic workflows (in beta). Ending runs doesn't stop the session's agent from starting another. To stop the activity for good:

1. List the open runs with `cma-server sched -config /etc/cma-server/config.yaml runs`, then repeat the command with `end-run <session-id> --all` in place of `runs`. Ended runs can't be resumed.
2. Save any files that are needed, such as those summaries.
3. Archive the session.

Saving comes before archiving, and archiving is the step that prevents a further run.